**Getting Claude to write code the way one team writes it**

An engineering manager at a logistics company reviews pull requests and notices a pattern. Code that her developers produce with Claude works, but it doesn't look like the rest of the codebase. She wants to know whether something in the Claude marketplace can give Claude her team's own rules.

Tseha (Tseha.io) is listed there for this purpose, under the tagline "Your coding standards, live in Claude." Its listing describes Tseha as the authoritative source of truth for an organization's development standards. Those standards are delivered directly to Claude, and the listing gives the reason: so that generated code matches how the team actually builds.

To try it, she opens Tseha's marketplace page and selects "Add to Claude." The listing's steps are to connect Tseha and sign in. Tseha is read-only and scoped per project.